A change review starts when you edit certain details of a live Sign in with Claude OAuth app (beta): its name, logo, or homepage, or its redirect URIs when you add one that the domain rules don't exempt. The edit saves immediately. While the review runs, sign-in usually keeps working, but users see the homepage's hostname where the app's name and logo would be. A new homepage hostname is stricter and limits sign-in to test users until approval. Organizations that Anthropic invoices need no review for changes.